After an acquisition, a construction-bid estimator has three Claude Platform organizations, each serving contractor clients. The plan is to pilot the no-retention option in the smallest one and handle the others next quarter.

That pilot can spread. Accepting the **Platform Zero Data Retention terms** in one linked organization can also turn on zero data retention (ZDR) in the others, where contractors who aren't eligible might then receive it. A platform that offers ZDR from more than one organization therefore separates eligible traffic from other traffic in all of them before it accepts anywhere. How many acceptances are needed depends on linking: the company accepts the terms in each organization unless the organizations are linked. An admin does this under **Programs** in the Verification Portal.